**Old pull requests as test cases for code review**

A past pull request that introduced a bug, later fixed, can serve as a test case with a known answer. Reviewing that pull request in its merge-time state with Claude Code's `/code-review` shows whether the review would have caught the bug. Helping to assemble such pull requests into a test set, running the review on each one and reporting the catches is the job of `/eval-builder`, a Claude Code command that Anthropic released in beta on December 14, 2026.